**Our agent's desktop has an email client and a shopping site. Which tool name means "send" or "purchase" so I can require sign-off?**

No such tool exists. In the beta computer toolset for the Python and TypeScript SDKs, placing an order or sending a message is carried out by a plain `left_click`, `type`, or `key` call. Your `confirm` callable, which approves or refuses each call, is given the tool and its input. It isn't given the screen, so a coordinate arrives without the button beneath it.

Decide by looking at which applications Claude can reach on that desktop. With mail and a store available, clicks and keystrokes can both have real effects, so those are the tools to gate through `confirm`.